**One complete request I can paste: Go plus a remote MCP server**

*Hackathon, short on time. I need a whole Claude API call in Go that asks about open tickets through an MCP server and permits only its search tool.*

This uses the MCP connector, a beta feature that attaches an MCP server's tools to a Messages request:

```go
response, err := client.Beta.Messages.New(ctx, anthropic.BetaMessageNewParams{
    Model:     "claude-opus-5-6",
    MaxTokens: 16000,
    Betas:     []anthropic.AnthropicBeta{anthropic.AnthropicBetaMCPClient2025_11_20},
    MCPServers: []anthropic.BetaRequestMCPServerURLDefinitionParam{
        {URL: "https://mcp.example.com/mcp", Name: "my-server"},
    },
    Tools: []anthropic.BetaToolUnionParam{
        {OfMCPToolset: &anthropic.BetaMCPToolsetParam{
            MCPServerName: "my-server",
            DefaultConfig: anthropic.BetaMCPToolDefaultConfigParam{Enabled: anthropic.Bool(false)},
            Configs:       map[string]anthropic.BetaMCPToolConfigParam{"search_tickets": {Enabled: anthropic.Bool(true)}},
        }},
    },
    Messages: []anthropic.BetaMessageParam{
        anthropic.NewBetaUserMessage(anthropic.NewBetaTextBlock("List my open tickets")),
    },
})
if err != nil {
    log.Fatal(err)
}
```

Swap in your own URL and tool name. Keep `Name` and `MCPServerName` identical, because both the server definition and the toolset are required and they must name the same server. The disabled default plus the enabled `search_tickets` entry forms the allowlist.